Editing a Claude Tag Bundle is within the Claude Tag API's reach, in addition to attaching one to a Slack channel or workspace. A Bundle is a named set of access to your tools for Claude in Slack. The API, a beta for Claude Enterprise organizations only, can change five parts of it:

- its instructions
- its GitHub repositories
- its loaded plugins
- its service credentials
- its allowed or blocked domains